**Why an allowed Playwright click can still be blocked**

A permission rule that allows a Playwright click does not guarantee that the click runs in Claude Code 2.1.340 or later. Browser and simulator actions from MCP servers are stopped whenever a safety check flags them, and an allow rule does not override that outcome. The check, and the blocking behavior, belong to Claude Code's auto mode.